Effort is the Claude API setting that changes how readily Claude thinks before answering and how deep that thinking goes. Raising effort is the remedy for shallow answers. Lowering it helps when routine requests are too expensive or too slow. When only one turn is unusually hard or unusually routine, the thinking for that turn can be steered from the prompt.